Porting a parcel-tracking chatbot's backend from Python to several other languages stalled on field names that didn't match the original code. The backend starts Claude Managed Agents (beta) sessions with per-session configuration changes, using the `agent_with_overrides` form of `agent`, and each SDK spells some of those fields in its own way.

The MCP server list, `mcp_servers`, is `mcpServers` in Java and PHP, `McpServers` in C# and `MCPServers` in Go, so the C# and Go spellings differ in capitalization. The system prompt, `system`, is `System` in C# and Go and `system_`, with a trailing underscore, in Ruby. The geography pin inside the `model` override, `inference_geo`, is `inferenceGeo` in Java and PHP and `InferenceGeo` in C# and Go. C# and Go also capitalize `Model`, `Tools`, `Skills`, `Effort`, `ID` and `Version`.